A three-person security team at an insurance broker watches company software through a commercial security platform all day. They want Claude activity to appear there too, but nobody on the team has time to write and maintain a custom connector.

Building one may be unnecessary. Security and compliance platforms have built integrations on top of the Claude Compliance API, the interface through which an organization programmatically pulls activity feed events, chat data, and file content. With such an integration, a team monitors Claude activity inside the tools it already uses. The team should check whether its platform is among the Compliance API integrations. The API itself is available to Enterprise plan organizations and to Claude Platform customers in Claude chats, and in a standalone Claude Enterprise organization the Primary Owner enables it from Organization settings > API.